An automation engineer named Dario runs Claude Code unattended from a nightly script. To give it instructions and tools, he copies configuration files into the working folder before each run and trusts that they will be picked up. He would prefer the script itself to say what Claude uses.

That preference matches the advice of the Claude Code team. By default, `claude -p` and the TypeScript and Python SDKs search for local `CLAUDE.md` files, settings and MCPs, which are servers connecting Claude to external tools. For non-interactive usage, it is usually better to specify these explicitly than to depend on the search. Dario can supply the instructions with `--system-prompt`, the MCP servers with `--mcp-config` and the settings with `--settings`, among other flags. He can then add `--bare` to the same command for roughly 10× faster startup.